**Is `inline-tools-2026-09-15` enough on its own to bring in an MCP server partway through a conversation?**

It isn't. Adding an MCP connector server mid-conversation is a beta feature of the Claude Messages API, and it takes two headers. One is `inline-tools-2026-09-15`. The other is a single `mcp-client` header, either `mcp-client-2026-09-15` or `mcp-client-2026-11-21`. Send only one of those two, and check that your platform accepts the one you pick. In the Python SDK, pass them to `client.beta.messages.create`:

```python
betas=["inline-tools-2026-09-15", "mcp-client-2026-11-21"]
```

The headers aren't a one-time setup step. Every request that continues the conversation has to include both of them again.